# Decision Guide: Should This Claude Feature Be a Workflow or an Agent?

This guide is for developers planning a multi-step feature with Claude. A workflow is a chain of calls to Claude through steps set in advance. An agent hands Claude a goal plus tools and leaves Claude to find the way. The deciding factor is your own understanding of the task, and three questions test it.

**1. Can you picture the exact flow or steps Claude should go through to solve the problem?**
If you can, build a workflow.

**2. Does your app's user experience (UX) constrain users to a set of tasks?**
That also calls for a workflow. Either this condition or the first one is enough.

**3. Are you unsure exactly what task, or what task parameters, you will give to Claude?**
In that case, use an agent.

## Applying the questions

Consider an "Image to CAD" application. A user drags and drops a picture of a metal part, and the app produces a STEP file, which is an industry standard format for 3D models.

The first question has a clear answer. Once a user supplies an image file, the developer has a pretty good idea of exactly what to do: have Claude describe the part, have Claude model it, render the model, and have Claude grade the rendering. All of it can easily be written out in code as a predefined series of steps. The third question finds no real uncertainty, since the task is known before any image arrives. Image to CAD is therefore a workflow.